A command that prints a long log, fails with an error message, or displays the contents of a large file adds tokens to a Claude API workload. Text on stderr counts just as text on stdout does. A cost estimate that includes only the fixed definition overhead will therefore miss this usage. Command outputs, error messages and large file contents are the additional token sources of the bash tool.